Anyone checking whether Claude can think, call a tool and receive the result under ZDR (zero data retention) will find the pattern eligible, with one caveat: Covered Models are subject to restrictions. As for maturity, its status is stable. The pattern in question is the tool loop with thinking on the Claude Messages API, where the second request is built from the first response.